# Timeline: the opening minutes of the ai-governance-legal cold-start interview

The `ai-governance-legal` plugin in Anthropic's claude-for-legal GitHub repository is set up through a skill called `cold-start-interview`. The skill's instructions put these opening steps in order.

**1. Install scope check.** Before the orientation, Claude is told to look at the working directory. If it is inside a project rather than the user's home directory, Claude warns once that the plugin may be project-scoped and can therefore read files only in that directory. The user then confirms one of two choices: continue with project scope and move files into the folder, or pause and reinstall user-scoped as QUICKSTART.md describes. If the working directory is the home directory, the check is skipped silently.

**2. Preamble.** Three or four short lines state that the plugin is for people who run AI governance: use-case triage, impact assessments, vendor AI review and policy monitoring. Anyone outside that area is pointed to `/legal-builder-hub:related-skills-surfacer`.

**3. The fork.** Quick or full setup is the preamble's question, asked ahead of every interview question. The 2-minute option captures role, practice setting and the AI regulatory regimes that apply (EU AI Act, NIST, state AI laws), and supplies working defaults for use-case triage thresholds, AI impact assessment (AIA) format and vendor AI positions. The full option takes 15 minutes.

**4. Orientation.** After the user picks, Claude explains in one paragraph what the plugin keeps in `~/.claude/plugins/config/claude-for-legal/ai-governance-legal/`: a practice profile (governance tiers, red lines, policy commitments), a use-case registry, impact assessments and vendor AI reviews. The user's practice, risk calibration and house conventions go into a plain-text file that the plugin reads every time, and any answer can be changed later.